**Is there an endpoint that reports what Claude Opus 5 supports, or do I have to scrape a web page?**

There is no need to scrape. The Models API lets an application query limits and capabilities programmatically, and that covers Claude Opus 5, whose Claude API model ID is `claude-opus-5`.

For reference, Claude Opus 5's published limits include a 1M-token context window and a 128K-token max output on the synchronous Messages API. Querying the Models API saves you from typing limits and capabilities into your code by hand, which is handy when the same application also targets another model such as Claude Opus 5.6, the current Opus model.